**NetSuite and Infor M3 compared: ERP scope lines in Claude for Manufacturing**

The `onboarding` skill of the Claude for Manufacturing plugin writes an `### ERP scope` section into the plant profile, describing what the plant's ERP holds. Its reference file `erp-scope.md` gives a NetSuite sample and then shows only the lines that read differently for Infor M3. Those M3 lines are Calls, Company / division (taken from the signed-in user), Facilities and Warehouses, Cost fields, Operation time unit, and Source of truth.

Cost fields is where the two samples diverge most. For NetSuite, the line names the field that holds each cost meaning and adds notes:

```markdown
- **Cost fields:** standard cost - not used (Standard Costing off) - average
  cost `averagecost` - last purchase `lastpurchaseprice` - purchase price
  `cost` (equals sell price on all 10 parts: not a cost basis)
```

Standard cost is unused here because Standard Costing is switched off. The `cost` field is flagged because it equals the sell price on every one of the plant's parts, which makes it a price, and quoting from it would give zero margin.

The M3 line is shorter:

```markdown
- **Cost fields:** standard cost - not available from M3 (on the gaps list) -
  last purchase price from purchase order lines
```

M3 does not supply standard cost to this plugin, so the item becomes a gap, and last purchase price is drawn from purchase order lines.

Source of truth is recorded per entity in both versions. The NetSuite sample splits it, with items and sales orders from the NetSuite connector and work orders from an MES export (the plant's production system). The M3 sample assigns items, sales orders and work orders all to the Infor M3 connector.